**Removing older model versions from Claude Code's picker**

On Amazon Bedrock or Google Cloud's Agent Platform, an administrator may not want users to see model versions older than the pinned ones when they run `/model`. The approach is to replace the built-in rows with a chosen list, which hides models without blocking them: a user who passes a hidden model's ID to the `--model` flag still gets it, and only restricting model selection stops that. The replacement goes in managed settings under `modelPicker`, for instance `{"modelPicker": {"replaceBuiltInOptions": true, "options": [{"model": "fable"}, {"model": "opus"}, {"model": "sonnet"}, {"model": "haiku"}]}}` when all four families are pinned.